**Q: Our analytics tag each streamed Claude API reply with whatever model we asked for. A teammate says that's unreliable now that we use server-side fallback. Is she right?**

She is. Server-side fallback hands a refused request to another model on the server, and that other model can take over partway through a streamed response. The model you first requested and the model that answered may therefore be different. If your analytics copy the model name from the outgoing request, a reply that fell back gets attributed to the wrong model. Record the model that answered. The Claude Platform example "Streaming a response with server-side fallback" demonstrates how to find that model and how to mark the point in the stream where the takeover happened.